Some Security posture attestation comments in claude.ai can remain under Anthropic's key even though the organization has configured a key of its own. A comment is the written answer stored with an attestation on a security control, and the ones affected are those saved before the organization's key became effective. Setup and activation are not always simultaneous with customer-managed encryption keys (CMEK), so an answer written right after setup could be among them.